**Can someone paste the exact encryption context keys for an EFS customer's KMS key policy on AWS?**

For Enterprise Frontier Safeguards (EFS) on Claude Platform, the customer follows the AWS KMS customer-managed encryption key (CMEK) guide and replaces the key policy's `StringEquals` block with this one:

```json
"StringEquals": {
  "kms:EncryptionContext:anthropic:org_uuid": ["<ORGANIZATION_UUID>"],
  "kms:EncryptionContext:anthropic:user_profile_id": ["<USER_PROFILE_ID>"]
}
```

`<ORGANIZATION_UUID>` is the ID of the platform's organization that carries customer traffic, without the `org_` prefix. `<USER_PROFILE_ID>` is the customer's user profile ID with that platform.

There is one other change from the guide: the customer doesn't limit the key to specific workspaces. When the key is ready, they send its ARN back to the platform, which registers it with Anthropic.